A student who had just cloned Anthropic's claude-agent-sdk-demos repository from GitHub wanted to read the definitions of the helper agents that the Email Agent demo uses, but she did not know which folder held them. The demo is an email client powered by Claude and the Claude Code SDK, meant for local development only.

Her answer was in `email-agent/CLAUDE.md`, the project file that holds instructions for Claude. Its first line reads:

```
- the subagents are in @agent/.claude/agents
```

The helper agents she was looking for are called subagents, and this line tells Claude that they live in the `agent/.claude/agents` directory, written with an `@` prefix as `@agent/.claude/agents`. She opened that directory inside the `email-agent` project to find them.